Three kinds of server-initiated request can be placed in the map that a Model Context Protocol (MCP) server sends under SEP-2322 (created 2026-02-03): `CreateMessageRequest`, `ElicitRequest` and `ListRootsRequest`. The client's replies are `CreateMessageResult`, `ElicitResult` or `ListRootsResult`. The TypeScript schema names these unions `InputRequest` and `InputResponse` and wraps them in maps:

```typescript
export interface InputRequests {
  [key: string]: InputRequest;
}

export interface InputResponses {
  [key: string]: InputResponse;
}
```

These definitions reflect the design as accepted in the Final proposal; authoritative requirements are in the current MCP specification.